Opsgenie, Incident.io and FireHydrant are the alternatives that the Engineering plugin in anthropics/knowledge-work-plugins lists for teams that handle incidents outside PagerDuty, the product whose MCP server the plugin includes. Any MCP server in that category works, since the plugin describes workflows by type of tool instead of by product. The category is called Incident management, and plugin files mark it with the placeholder `~~incident management`.